**Turning off tracing in the C# Vertex AI client**

Native OpenTelemetry tracing, which the Anthropic C# SDK's Anthropic.Vertex package introduced in version 0.6.0 (2026-10-14), can be switched off in either of two ways. From outside the code, set an environment variable:

```sh
export ANTHROPIC_OPEN_TELEMETRY=false
```

From inside the code, initialize the client with this setting instead:

```csharp
OpenTelemetry = false
```